A chief operating officer sees that the engineers produce more code than ever and asks what concrete target could turn that into earlier launches. DoorDash co-founder and CTO Andy Fang set one. In an Office Hours interview with Boris Cherny, creator of Claude Code at Anthropic, he said that after broad Claude adoption and what he called "massive increases in throughput," he challenged the entire team to use AI to get projects done in 3 to 5x less time. His example was a project that would have taken 12 weeks the previous year: try to finish it in at most four weeks. The figure is a challenge that Fang posed to the team, and he described it as a stretch goal that DoorDash would see if it could hit.